**If three backup models are listed, how many replies come back?**

*I'm sketching our handler and assumed I'd receive each refusal separately, then the final answer.*

You receive one response. Server-side fallback, in beta on the Claude API and Claude Models on Google Cloud (Anthropic managed) with `server-side-fallback-2026-07-01`, retries a request that a safety classifier refused on another model and returns a single response to the caller. A `fallbacks` list holds one to three entries, which run in order with one attempt each, all inside your original request.

That single response can still be a refusal. If any model refuses with an excluded category, the API returns that refusal and tries no further models. With `"default"` routing, which is one level deep, a refusal from the selected model becomes the response.